**Q: So I'm developing locally, I put an HTTPS tunnel in front of the commerce-agents storefront-mcp-server so my hosted agent can reach it, and everything comes back as 421. What's going on?**

The 421 comes from the server's DNS-rebinding check, which answers that way when the tunnel doesn't rewrite the `Host` header. For development, the storefront-mcp-server README in anthropics/commerce-agents says to reach the server through an HTTPS tunnel that does two things: it terminates on loopback, and it rewrites the `Host` header to `127.0.0.1:<port>`. With the server at its usual address of `127.0.0.1:8200/mcp`, the rewritten header is `127.0.0.1:8200`. Check your tunnel's settings for the header rewrite.